If a Claude app calls two tools while answering an eval case, the saved transcript lists each call and each reply as a distinct entry. In the `/claude-api build-eval` trace format, a reply is `{role: "tool_result", content}`. A call is `{role: "tool_call", name, content}`, its `content` being the arguments in pretty-printed form. Extended thinking has no role of its own: reasoning that came just before a call or an assistant message is attached to that turn through the optional `thinking` field.